A deployed SSH setting that shows no effect in Claude Desktop calls for up to three checks. The first is placement: with a Claude account, Desktop ignores these keys in its own device management policy, because they belong in Claude Code's managed settings. The other two concern a managed settings file, such as `/Library/Application Support/ClaudeCode/managed-settings.json` on macOS. Its contents must be valid JSON, and every user's account must be able to read it. These checks cover `sshConfigs`, `sshHostAllowlist`, and `disableDesktopLocalSessions`.